**Porting guide: moving refusal detection from the Messages API to Managed Agents**

Code that spots a refusal in a Messages API stream can't be reused unchanged in Managed Agents, because the two APIs put the signal in different places. A refusal here means that a safety classifier stopped Claude's response for a possible policy violation.

**Step 1: Confirm the platform.** Streaming refusals in Managed Agents are in beta, for all models, and are listed for two platforms only: the Claude API and Claude Platform on AWS.

**Step 2: Find the old check.** With the Messages API, a stopped stream finishes with `stop_reason` equal to `"refusal"`, and `stop_details` arrives on `message_delta`. In the Python SDK, the check usually follows the end of the stream:

```python
response = stream.get_final_message()
refused = response.stop_reason == "refusal"
```

**Step 3: Move to the new event.** Managed Agents ends the refused turn and lets the session go idle. The event to watch in the session's stream is `session.status_idle`, which carries the refusal information.

**Step 4: Test two fields.** A single comparison is no longer enough. A refused turn can show `"end_turn"` in `stop_reason.type`, and its `stop_details` can be `null`, so `"refusal"` in either field counts. This Python function takes a `session.status_idle` event that has been parsed into a dictionary:

```python
def turn_was_refused(idle_event: dict) -> bool:
    for field in ("stop_reason", "stop_details"):
        value = idle_event.get(field)
        if value is not None and value.get("type") == "refusal":
            return True
    return False
```

| | Messages API | Managed Agents |
| --- | --- | --- |
| Event | `message_delta` | `session.status_idle` |
| Test | `stop_reason` is `"refusal"` | `stop_reason.type` or `stop_details.type` is `"refusal"` |